Databricks had been Block's primary data engineering platform for years before Claude entered the picture. "We've worked with Databricks for years as our primary data engineering platform, using their Spark capabilities for our data processing needs," said Bradley Axen, Block's Principal Data and Machine Learning Engineer, in Anthropic's case study. Block then saw a chance to combine those capabilities with large language models and its internally built technology to democratize data access across the organization.